Zoom's per-user daily limit restricts meeting and webinar create/update operations to 100 per day per user, and the count resets at 00:00 UTC. This is reported by the `build-zoom-rest-api-app` skill in the partner-built Zoom plugin (anthropics/knowledge-work-plugins), which covers the Zoom REST API. For bulk operations, the skill recommends distributing the work across different host users.